A single file may be referenced by several chat messages, and the messages may be spread across more than one chat. For that reason the Claude Compliance API does not tie a file to one chat or one message. Its `FileRetrieveResponse` metadata object reports the attachments as two arrays of strings: `message_ids` for the chat messages and `claude_chat_ids` for the chats.